The `self` entry, written `{"type": "self"}`, lets a Claude Managed Agents coordinator (beta) spawn copies of itself and delegate to them. It goes in `subagents.predefined_agents` of a `multiagent_20261001` block and can share that list with string IDs and `{"type": "agent", ...}` references. A roster holds at most one such entry, and no agent should be named `self`.

```python
"predefined_agents": [
    reviewer.id,
    {"type": "agent", "id": test_writer.id, "version": 4},
    {"type": "self"},
]
```